**Q: I saw something called Lusha in the Claude marketplace. What is it for?**

Lusha is a plugin in the Claude marketplace for finding and enriching B2B (business-to-business) contacts and companies. According to Lusha's listing, you ask Claude for a contact, and Lusha returns that person's verified business email, direct dial and company details. The results also carry dated buying signals, such as funding rounds or job changes. The listing suggests this sample prompt: "Find 20 VP of Engineering contacts at Series B companies in New York, and tell me who raised funding this quarter." That single request covers both parts of the job, finding the people and reporting a signal about their companies.